**The error suggests removing my `tool_addition` block that defines `wait`, but Claude already used that tool twice. Follow the suggestion?**

Not in your case. Removing the block, the fix that the Messages API error message names, is an option only when Claude never called the custom tool. Since your custom `wait` replaced the async wait tool and has calls, rename it in every block that defines it and in both earlier calls in `messages`.

A later reference to `wait` won't restore the wait tool until that is done. Editing an already-sent `system` message invalidates the prompt cache from there on and can fail the prefix check for later thinking blocks. On a message thread, replay the conversation in a new create request.